**Q: I've run analysis pipelines for years, and I distrust anything that hands me a conclusion without showing its work. If an AI agent chains a bunch of ToolUniverse tools together, can I see what happened along the way?**

Yes. ToolUniverse, available to Claude as a desktop extension in the Claude Desktop App, is designed so that every step can be inspected. Its AI scientists (AI agents that carry out research tasks with you) compose end-to-end workflows that link datasets, models, and analysis pipelines. Before an agent chooses its next action, it records the inputs and outputs. This inspectability comes from ToolUniverse's standardized tool use, in which agents discover and execute tools through local Python functions and through remote services served over MCP, the Model Context Protocol.